A sewing assistant sends Claude several layers of material: tool definitions for fabric lookup, a house style guide, a pattern file, a photo of the user's seam, and lookup results. These layers change at different speeds, so the developer wants several "reuse up to here" points.

Those points are prompt-caching breakpoints, created by adding `cache_control` to a block. One Claude API request holds at most 4 of them. Any content block is eligible:

- tool definitions
- system text blocks
- message content blocks of type `text`, `image`, `tool_use`, `tool_result` or `document`

```json
{"type": "text", "text": "<style guide>", "cache_control": {"type": "ephemeral"}}
```

Five layers do not require five markers. Tools render before the system prompt, so a marker on the last system block caches both together. That leaves three for the pattern `document`, the seam `image` and the latest `tool_result`.